Wanting a practice-streak counter on her iPhone, a cello student opens an incognito chat in the Claude app and asks for one. She gets nothing she can put on her Home Screen.

What she needs is a custom widget from Claude for iOS, and a widget can't be made in an incognito chat. She has two ways to start. She can ask in a regular chat, in the manner of "Make me a water tracker widget," describing her streak counter instead. Or she can begin from a template in Settings > Widgets in the Claude app.

Model choice matters too: Claude makes the best widgets with the newest Opus or Sonnet model. Custom widgets are in beta on the Pro, Max, and Ultra plans, and they need the latest Claude app with iOS 26.4 or iPadOS 26.4 or later.